**Token totals that come up short**

A finance analyst, Priyanka, sums tokens from the top-level request entries in her company's Claude API traces. On requests that use the advisor tool, her figure is lower than the one she gets by adding up every model run in the trace.

The explanation lies in where OpenTelemetry token usage attributes are recorded. Each `anthropic.model_request` span, which stands for one run of a model, carries them. An API request's span, such as `anthropic.messages.create`, has them too, but there they total only the model requests directly under that span.

On the Messages API, a tool that calls a model, such as the advisor tool, has its model request under the tool span, so the request span's total leaves it out. Priyanka can sum the `anthropic.model_request` spans instead, without adding the request-span totals on top, since those repeat the direct children.